A fleet that mixes Windows, macOS and Linux can run a separate status line program per system in Claude Desktop on 3P. The recognized names are `win32`, `darwin` and `linux`; an unknown one like `windows`, or a path in the wrong form, disables the status line on all systems. Windows paths begin with a drive letter, while macOS and Linux paths contain neither a drive letter nor a backslash. The top-level `command` is always needed and serves any system left out. These entries go in the `platformOverrides` attribute of `sessionStatusLine`, to be added only once all devices are updated.